**Which code lies behind a `409` on a Bundle credential?**

Among the credential errors of the Claude Tag API, status `409` points to a conflict with a credential that the Bundle already holds. If that credential shares your `allowed_hosts` and `path_prefixes`, the code is `credential_already_exists`. If it is read-only and covers one of your hosts, the code is `credential_host_in_use`. Status `503` has a single credential code, `create_outcome_unknown`. The remaining credential errors use `400`. The API is in beta and serves Claude Enterprise organizations only.